**Q: I built a desktop-control agent on Claude's computer use beta (`computer_20251124`) a while ago. Is it still beta, and can I just swap the version string for the newest one?**

The computer use tool left beta on the Claude API on August 19, 2026, as the `computer_toolset_20260801` toolset. This version needs no beta header, supports batch actions (several actions in one turn), has `zoom` enabled by default, and offers per-member configuration through `configs`. It was released for Claude Fable 5, Claude Mythos 5, Claude Opus 5, Claude Sonnet 5, and Claude Opus 4.8.

Swapping the string isn't enough. Upgrading an existing integration changes both the request shape and your tool handling, so treat it as a migration. Earlier beta versions, including `computer_20251124`, remain available while you do that work.